Picture a Claude Messages API request whose input has grown to the trigger threshold configured for it. The server notices the token count, condenses the conversation so far into a summary, and stores that summary in a `compaction` block. Instead of stopping there, by default it goes on producing the response from the compacted context. Detecting, summarizing, creating the block and continuing all happen on the server side, and together they are how the beta feature threshold compaction works.